**Mail and Teams work, but Word and PowerPoint files won't open. Missing permission?**

*We've got the local Microsoft 365 connector running in Claude Desktop on 3P. Search is fine, and so are mail, calendar, and Teams. But ask Claude to read a Word document or a PowerPoint deck and it can't. I was about to add more scopes in Entra.*

Look at the network before the permissions. That pattern, where Word and PowerPoint files fail while search, mail, calendar, and Teams work, points to a firewall or proxy blocking the host that serves the PDF version of the file. Allow `*.svc.ms` on the firewall or proxy. If the files remain unreadable afterward, find the blocked host in the firewall's or proxy's log and allow that host too.